**Q: I have several custom connectors in Claude but rarely use most of them. Is it fine to leave them all on?**

Turn off the ones you aren't using. That is a recommended security precaution for custom connectors, the remote MCP servers you add to Claude by URL, because their tools can read and change data and act on your behalf. You don't have to remove a connector to do this. In a conversation, click the **+** button, find the connector under **Connectors** or **Plugins**, and switch its toggle off. Outside a project, turning a connector off also turns it off in your new chats until you turn it back on.